**String ID and `{type: "agent"}`: configuration comes from the agent**

The string form of `agent` and the object form `{type: "agent", id, version}` both point a session at a stored agent in Claude Managed Agents (beta, header `managed-agents-2026-04-01`). With either one, `model`, `system`, `tools`, `mcp_servers` and `skills` are taken from that agent. CreateSession has no such fields of its own; they appear in a session request only inside the `agent_with_overrides` form.

```json
{
  "agent": { "type": "agent", "id": "agent_def456", "version": 4 },
  "environment_id": "env_abc123"
}
```